Data that a Claude Code plugin must keep across plugin updates does not belong under `${CLAUDE_PLUGIN_ROOT}`, since that location does not survive an update. The folder that does survive is `${CLAUDE_PLUGIN_DATA}`. Each plugin gets one such folder, and all projects share it. A path like `${CLAUDE_PLUGIN_DATA}/data.db`, used for a local database in the plugin-dev toolkit's MCP server types reference, follows this rule.